A hook handler in Claude Code is the user-defined code or endpoint that runs when a lifecycle event fires and the hook's matcher matches. At that moment Claude Code hands the handler JSON context describing the event. Command hooks receive the JSON on stdin, and HTTP hooks receive it as the body of a POST request. With that input the handler can inspect what is happening, take action, and optionally return a decision.